**The key is enabled, yet the error says otherwise**

On Monday morning every call from a museum audio-guide generator comes back with a 400 and this message:

```text
Customer-managed encryption key is disabled or revoked. Re-enable the key to restore access.
```

The developer opens AWS KMS, sees the key is enabled, and is puzzled. The error, `cmek_key_disabled`, belongs to customer-managed encryption keys (CMEK) and has a broader meaning: the key management service refused Anthropic's call. The causes to check, in order, are:

1. The key is disabled.
2. Anthropic's access to the key was removed. The provider's setup page shows the access Anthropic needs.
3. On AWS KMS, the key policy lists workspaces but omits this one.
4. On AWS KMS, an IP condition blocks Anthropic's outbound IP addresses.

With the first cause ruled out, he moves to the second. After the fix, two limits apply when access returns.